`Login expired · Please run /login` was how Claude Code versions before v2.1.235 reported a held account, meaning a Claude account that had been suspended. The recovery steps for that message can't clear a hold, because the hold applies to the account and not to the login. From v2.1.235, Claude Code reports the suspension with a `Your account is on hold` message instead.